Claude Code extensions attach to different parts of the agentic loop, the core loop in which Claude does its work. They span a range of activation patterns. Some are always-on context that Claude sees in every session, as CLAUDE.md is. Others are on-demand capabilities that either you or Claude can invoke, as skills are. At the far end is background automation that runs when specific events occur, which describes hooks.